**Q: I assumed one cache lifetime covers every request my Claude Agent SDK agent makes, subagents included. Is that how it works?**

Not quite. Claude Code sorts requests into two buckets for the prompt cache TTL (time to live, meaning how long an entry lasts). The main conversation bucket holds your own turns together with the helpers Claude Code runs inline with them. Requests made outside that conversation, such as subagents, fall in a second bucket with a separate TTL control.

You can set the first with `CLAUDE_CODE_PROMPT_CACHE_TTL` or the `promptCacheTtl` setting, and the second with `CLAUDE_CODE_SUBAGENT_PROMPT_CACHE_TTL` or the `subagentPromptCacheTtl` setting. The `ENABLE_PROMPT_CACHING_1H` variable asks for one hour in both buckets, and the per-bucket controls take precedence over it.